A timestamp such as 23:59:59, which lands in the last second of a minute, is treated as the start of the following minute by the legacy Claude Enterprise token usage report. The rule covers both ends of the date range on `GET /v1/organizations/analytics/usage_report`: the exclusive end, `ending_at`, and the inclusive start, `starting_at`. The range in this example begins at 2026-03-10T00:00:00Z, although the value names the last second of March 9.

```http
GET /v1/organizations/analytics/usage_report?starting_at=2026-03-09T23:59:59Z
```